A developer maintaining a PHP booking site for a chain of yoga studios wants Claude to draft class descriptions. Her first attempt is a hand-written HTTP helper that assembles request bodies and decodes responses, and each new feature means more of that plumbing to maintain.

Anthropic publishes an official SDK for PHP, so she can call the Claude API through client methods. It is distributed as the Composer package `anthropic-ai/sdk`, and the install command adds `guzzlehttp/guzzle` alongside it:

```bash
composer require "anthropic-ai/sdk" "guzzlehttp/guzzle"
```

With both packages in the project, she can construct the standard client:

```php
use Anthropic\Client;

$client = new Client();
```

This client picks up `ANTHROPIC_API_KEY` from the environment, or another configured credential. Her class-description requests then go through `$client->messages->create()`, and the home-made helper can be deleted.